**Event deltas and the thread a connection reads (Claude Managed Agents, beta)**

Event deltas deliver an agent's response text as a live, best-effort preview, and their reach is limited to the thread behind the open connection. In a multiagent session, the session-level stream previews the primary thread and nothing else. Previews from a child thread, where a subagent works, are never cross-posted to it. Following a subagent's text during generation takes a second connection, opened on `GET /v1/sessions/{session_id}/threads/{thread_id}/stream` with its own `event_deltas[]` query parameter. The opt-in applies per connection, so setting it on the session-level stream does not carry over to any thread stream.